Someone who wants Claude to act as a data analyst or a writing assistant inside Claude Code needs to change Claude's role, since Claude Code's standard instructions are written for software engineering tasks. The four built-in output styles all keep those engineering instructions and add to them. The feature that can make Claude something other than a software engineer is a custom output style, with instructions written by the user.